Files on disk and outbound traffic from the sandbox can stay inside your own environment while Anthropic keeps driving a Claude Managed Agents agent loop. In this arrangement a command such as a bash call executes in your container, and its input and output travel to Anthropic's control plane, since the model has to read the result. The two web tools, `web_search` and `web_fetch`, execute on Anthropic's servers regardless. You choose this split by creating an environment whose `config.type` is `"self_hosted"`.